**Q: The citations in my offer review from the claude-for-legal hiring-review skill all have bracketed labels. What do they mean, and should Claude tidy them away in the final version?**

They record where each citation came from, and the hiring-review skill in Anthropic's employment-legal plugin tells Claude never to strip or collapse them. The tags are:

- `[Westlaw]`, `[CourtListener]` or the MCP tool name, for citations retrieved from a legal research connector
- `[web search — verify]`, for web-search citations
- `[model knowledge — verify]`, for citations recalled from training data
- `[user provided]`, for citations you supplied

According to the skill, citations tagged `verify` carry higher fabrication risk and should be checked first.